# Troubleshooting a Weekly Plan Made with Claude and Connected Tools

**The plan treats every meeting and email alike.**
An open prompt like "Plan my week" makes the Claude app search all meetings and emails. Supply a timeframe and priorities. "Plan my week, focusing on client meetings and budget proposal items" tells Claude exactly which calendar entries and threads to prioritize.

**Company-wide material is not in the results.**
With calendar, email and similar tools connected individually, the search covers only what your own account can access in those tools. For a single search across team SharePoint documents, company-wide Slack channels, other people's shared files and company knowledge bases, look in your sidebar for a project called "Ask [Your Company Name]". An admin sets up this separate project and connects it to company-wide sources. Your own permissions in each tool still govern the results, except with a custom connector using a shared credential such as an API key, which shows everyone what that credential can access.

**The document is too long, too sparse or styled wrong.**
Say so in a follow-up prompt. Claude can tighten spacing so more fits on one page, switch the font (Arial in place of Times New Roman, for instance), make the plan more detailed, or list each meeting's attendees with their email addresses.

**The plan sits in a file you never open.**
A Word document is one option among several. Claude can also save the plan as a spreadsheet, add it to your Notion workspace, or send it to you as a Slack message. For tools like Notion and Slack, enable the connector first, then ask Claude to output there.